"Manage access" is the starting point for delegating smart reports in Claude Enterprise. It sits in Analytics > Smart reports, at claude.ai/analytics/insights, and clicking it opens the "Who can run reports" screen. Under "Add people", type a name or email and pick the person. They then appear under "People with access", where the "Can run reports on" column is used to choose what they can report on.